**Q: I want to rewrite the warning our staff see about trusting a Claude Code plugin so it points to our help desk. Where do I replace the text?**

You can add to the warning but not replace it. The `pluginTrustMessage` managed setting appends your organization's text to the trust warning in the `/plugin` details pane, and the warning's own wording stays unchanged. A line pointing to your help desk would appear as an addition to it.

Timing differs for people who install by typing the command. On Claude Code v2.1.339 or later, users who type `/plugin install` with `name@marketplace` or a git address see your text after the install, so write something that still makes sense once the plugin is installed.